**Preparing Ubuntu 22/23 with the mandatory packages for a Zoom meeting app**

To get an Ubuntu 22 or 23 machine ready for compiling, a developer runs `apt-get install -y build-essential cmake`. The next group is not optional: libx11-xcb1, libxcb-xfixes0, libxcb-shape0, libxcb-shm0, libxcb-randr0, libxcb-image0, libxcb-keysyms1 and libxcb-xtest0, installed with the flags `--no-install-recommends --no-install-suggests`. This set of X11/XCB libraries is labelled "required by SDK" in the Linux reference for the Zoom Meeting SDK, which ships in the partner-built Zoom plugin in anthropics/knowledge-work-plugins.